**Q: Our OAuth server is connected to Claude Tag via Federated agent access. We return a detailed `error_description` on failures, but Claude only says `injection failed`. Shouldn't it show our explanation?**

Claude doesn't read `error_description`, so put that detail in your server's log rather than in the response.

When an authorization server rejects the grant, Claude reports `injection failed` with HTTP 502. Your server's log shows a `POST` to the token endpoint answered with a 4xx, typically:

```json
{"error":"invalid_grant"}
```

This means that your server didn't accept Claude's identity token as a JWT bearer assertion. The checks to go through are the grant shape, audience, issuer and keys, token type, subject, and the format of the response.